**Q: I just installed the Zoom plugin for Claude and have a rough app idea. Where do I begin?**

Begin with `/start`. The Zoom plugin is a partner-built Claude plugin kept at `partner-built/zoom-plugin` in the GitHub repository anthropics/knowledge-work-plugins, and it implements its slash workflows as skills under `skills/`. The skill named `start`, invoked as `/start`, is the plugin's default entry skill. Its description opens with "Start here for any Zoom integration or app idea," so a rough concept qualifies as well as a detailed plan. From that entry point Claude routes the idea to the right Zoom product and build path. The skill's instructions are in `skills/start/SKILL.md`.